**Q: We sign our host keys with a CA and ship a `@cert-authority` line to every machine. That covers Claude Desktop's built-in SSH client too, right?**

It doesn't. The built-in SSH client, which Claude Desktop uses for SSH remote sessions when `sshTransport` is `builtin` and in some other cases, doesn't evaluate `@cert-authority` entries. It looks for the host's key as a plain entry in the device's `~/.ssh/known_hosts`, and it won't prompt the user to accept a key it hasn't seen. Have each user connect to the host once from a terminal before adding it in the app, and make sure the key is in that file as a plain entry. Certificate host keys do apply when the device's OpenSSH client makes the connection.